**Q: I'm brand new to all this. Does Claude Academy have a lesson that tells me what generative AI even is, and what would I get out of it?**

Yes. Look for "Generative AI fundamentals" in Claude Academy's AI Fluency Framework Foundations course. The lesson has two stated goals. By the end, you should be able to define generative AI and explain how it differs from other AI types. You should also be able to recognize the key characteristics and technological foundations of generative AI. As a preview of the first goal, generative AI creates new content, while other types of AI only analyze what already exists. The lesson includes a video that uses large language models like Claude to explain the technology.